**The sign-in condition for label blocking in Claude's add-ins**

For a blocked Microsoft Purview sensitivity label to take effect in Claude for Word, Excel, PowerPoint, or Outlook, the member must be signed in with an account that belongs to the organization's Claude organization. Setups on third-party platforms are configured through their own settings. Besides these four add-ins, the Microsoft 365 connector also applies the block. Anthropic set out this coverage on November 18, 2026 for sensitivity label blocking, a best-effort public beta on Claude Enterprise plans.